**My Compliance API key has the delete scope, yet a project delete still returns 403. Doesn't a 403 always mean a missing scope?**

Not always. An organization's compliance settings can block a delete with a 403 `permission_error` regardless of scopes. Two calls can hit this:

* `DELETE /v1/compliance/apps/projects/{project_id}` on a project in the new projects experience
* `DELETE /v1/compliance/apps/chats/files/{claude_file_id}` on one of that project's files

Read `error.details.error_code` to learn which refusal you got. With `organization_requires_own_api_key`, resend using a Compliance Access Key covering only the project's organization. With `organization_compliance_restricted`, do not retry. Branch on that code and not on the message, because the file delete phrases these errors differently from the project delete.